One narrow job, plus a statement of which connectors get read: that is what Anthropic's contributing guide for Claude for Financial Advisors expects of every agent in the plugin. A person adapting the plugin who adds an agent therefore limits it to a single task and names the third-party connectors it draws on. The definition is saved as a Markdown file following the pattern `agents/<name>.md`.